The symptom of a prompt edit made during a downgrade shows up late. When a harness moves from Claude Fable 5.1 to an older model and rewrites `system` or the tool list for good, the older model's turn reports only that it dropped thinking blocks it cannot read. The break arrives on the next Claude Fable 5.1 turn, where blocks created under the earlier text meet the rewritten text. Depending on what changed, the Claude API's preserved-thinking diagnosis names it `system_rerendered`, `tool_set_changed` or `tool_schema_changed`.